The enforce-voice command in Tribe AI's Brand Voice plugin for Claude Cowork treats voice and tone as two separate things. Voice consists of constants, written as "We Are / We Are Not" statements, which Claude applies to the content as given. Tone is the part Claude is told to flex for context, and the command names three dimensions along which it moves: formality, energy and technical depth.